**Verifying EFS when the bucket is already busy**

*We're adding a second Claude workspace with Enterprise Frontier Safeguards (EFS) on. It points at the bucket our first workspace has been writing to. Do I just watch for fresh objects like last time?*

Not in this case. When another workspace already sends data to your bucket, don't rely on new objects under `slab/` or `safeguards-data/slab/`. Follow "Check your setup" in the EFS setup guide instead. There's a second exception to plan for: if a customer holds their own bucket, verify with the check for a linked workspace, which is the workspace that such a customer's requests go through.